Automatic management of Claude's thinking blocks arrived on the Claude API on October 28, 2025. It came as an expansion of context editing, the feature that supplies strategies for managing conversation context automatically and that had entered beta about a month earlier. The addition was called thinking block clearing, and it is identified as `clear_thinking_20251015`.